**Q: I just walked Claude through my commission reconciliation step by step. If I use `build-agent` in Anthropic's Small Business plugin to turn it into a skill, I assume it starts over and interviews me from scratch?**

No. The `build-agent` skill's capture guide, `reference/capture.md`, tells Claude that when a task was walked through in the current conversation, the transcript is the specification, and it says directly: "Do not start over with questions." Claude is instead told to extract four things from what already happened:

- **The sequence:** what happened, in order.
- **The sources:** every file, system or place that data came from.
- **The decisions:** every point where a judgment was made.
- **The corrections:** everywhere you said "no, actually".

This applies only when the task was actually performed in that conversation.